**Nightly pruning job, Rust, with a PHP port coming later. What removes one outdated memory without touching the rest of the store?**

Use `DELETE /v1/memory_stores/{memory_store_id}/memories/{memory_id}` on the Claude Managed Agents memory store (beta). The SDK method names are:

- Rust: `client.beta().memory_stores().memories().delete()`
- PHP: `$client->beta->memoryStores->memories->delete()`
- Java: `client.beta().memoryStores().memories().delete()`
- Python and Ruby: `client.beta.memory_stores.memories.delete()`

A Python call, with `mem` as the stale memory and `store` as its store, looks like this:

```python
client.beta.memory_stores.memories.delete(
    mem.id,
    memory_store_id=store.id,
)
```

Clearing stale or redundant entries before the store reaches 10,000 memories keeps room for new writes. The deleted memory's versions, the snapshots written on each change, are not deleted with it, so the audit trail still covers it.